A monthly adoption chart at an agricultural research company has grown a large "other" slice. The script behind it sorts Claude Enterprise sessions by product, and it meets labels that it does not recognize.

The labels come from the August 26, 2026 extension of the Compliance API local session endpoints, in beta for Claude Enterprise organizations. The `product_surface` value `claude_science` identified Claude Science sessions. Values beginning with `office_agents` identified Claude for Microsoft 365 sessions in Excel, PowerPoint, Word, and Outlook. The first needs an exact match and the second a prefix match:

```python
def label(product_surface):
    if product_surface == "claude_science":
        return "Claude Science"
    if product_surface.startswith("office_agents"):
        return "Claude for Microsoft 365"
    return "other"
```

The script keeps using its existing Compliance Access Key with the `read:compliance_user_data` scope.